`created_by` is the field on a plugin or a plugin version in the Claude Platform Plugins API that lets you recognize your own uploads. The object counts as yours when `created_by` is an `api_actor` carrying the `api_key_id` of your API key. To learn that ID, read it on an earlier upload that you made with the same key. This test is used after a failed upload, when you need to know whether your first attempt was stored.